**How many hooks and deny rules to keep in Claude Code**

Hooks and deny rules are the enforced configuration in Claude Code: the harness applies them rather than leaving the choice to the model. Keep that enforced set small, whether the rules live in personal settings, repository settings, or the organization's managed settings. Each hook or deny rule has two ongoing costs. It will now and then fire when it shouldn't, and somebody has to maintain it. A setup that has grown to forty of them probably consists mostly of preferences that Claude could have weighed on its own.